# How to review a Claude Code plugin before installing it in the terminal

These steps let you see what a plugin contains and decide who gets it. A plugin adds skills, agents, hooks, and MCP servers to Claude Code, and it comes from a catalog called a marketplace. The example uses `commit-commands`.

**1. Open the details pane.** Start Claude Code with `claude` in your project. Type the install command with only the plugin's name, and don't pick an entry from the suggestion list:

```text
/plugin install commit-commands
```

When more than one marketplace offers a plugin by that name, look at the **Marketplace** row to confirm which one you opened.

**2. Read the pane.** It shows the plugin's description and may include **Will install**, which lists the commands, agents, skills, hooks, and MCP and LSP servers the plugin adds. For a plugin from a local or custom marketplace, you may see `Components will be discovered at installation` in its place. Plugins can run hooks and MCP servers, so read this before continuing.

**3. Pick a scope.** The scope decides where the plugin is enabled:

- **Install for you (user scope)** makes it available to you in every project on this machine.
- **Install for all collaborators on this repository (project scope)** enables it for everyone working in the repository.
- **Install for you, in this repo only (local scope)** limits it to you and this one repository.

**4. Verify.** Type `/` and look for skills named `/<plugin>:<skill>`, such as `/commit-commands:commit`. The **Installed** tab in `/plugin` shows the plugin with its scope, and `claude plugin list` in your shell prints that list with `Version`, `Scope`, and `Status` lines.